A team reviewing last month's Claude activity usually has two questions: how many tokens and requests were used, and what they cost in US dollars. Claude Platform's beta Usage and Cost Analytics API gives each question its own endpoint, and either one can slice the history by `actor`, `product`, `service_tier`, `api_key_id`, `workspace_id` or `model`, among other dimensions. Token and request counts come from `GET /v1/organizations/analytics/usage`, and the USD figures come from `GET /v1/organizations/analytics/cost`.